`claude --cloud` starts a Claude Code cloud session, and it works with repositories on GitHub Enterprise Server (GHES) for Team and Enterprise plans once an Owner has connected the instance. Clone the repository, substituting your own hostname and path, then run the command inside it:

```bash
git clone git@github.example.com:platform/api-service.git
cd api-service
claude --cloud "Add retry logic to the payment webhook handler"
```

Claude Code detects the GHES hostname automatically from the git remote in the working directory and routes the session through the organization's configured instance.